**I ran `docker compose down` on a retiring Claude Enterprise MCP tunnel host, yet `docker compose ls -a` still lists another project from that directory. Did I miss something?**

Yes, each extra project from that directory needs its own stop. The standard command, run in the departing install's deployment directory, stops the tunnel client and then removes the containers:

```bash
docker compose stop tunnel-client && docker compose down
```

For every other project listed, repeat it with `-p <name>` following both occurrences of `docker compose`:

```bash
docker compose -p <name> stop tunnel-client && docker compose -p <name> down
```

The host's schedule needs attention too. If a daily renewal for this install is set up there, remove it as part of the same step.